**Are my prompts kept on the server, or only Claude's answers?**

*I get that batch results have to wait somewhere until I download them. Surely it's only the outputs that are held, though?*

Both sides are held. The Message Batches API, Claude Platform's tool for asynchronous bulk processing of Messages requests, stores inputs and outputs on the server until the batch completes and its results are retrieved. Asynchronous processing requires this: you submit the requests at one moment, the system processes each independently, and you collect the results after processing has ended for all of them. Request and response data is stored for up to 29 days after batch creation. To remove a batch sooner, delete it after processing with `DELETE /v1/messages/batches/{batch_id}`.